The Claude for Open Source Program from Anthropic lists core contributors among the people who should apply for its 6 months of free Claude Max 20x. A core contributor, in the program's terms, is a listed committer or maintainer on a recognized foundation or language project. The named examples are CPython, the Rust team, the Node.js TSC, an Apache PMC, CNCF, Kubernetes, the Linux kernel, Django and Rails, and similar projects also count.